**`model.speed` in `anthropic_beta_bedrock_agent`**

`model.speed` is a read-only string in the Anthropic Terraform provider's `anthropic_beta_bedrock_agent` resource, which defines a Managed Agents agent on Amazon Bedrock. It holds the inference speed mode and has two available values, "standard" and "fast". The default is `standard`. The `fast` mode provides significantly faster output token generation at premium pricing. Not all models support `fast`, and invalid combinations are rejected at create time.